Tax season is six weeks away, and a bookkeeping app that explains expense categories through the Claude API expects several times its usual traffic. One engineer proposes waiting and hoping the organization gets bumped up on its own before the rush.

Waiting is not the only route. The Claude API does assign each organization a usage tier automatically, and an organization can reach a higher tier over time. An organization can also ask for higher limits directly.

A sensible order for the team is to first view current values in the Claude Console, with rate limits (requests and tokens per minute) at https://platform.claude.com/spending/rate-limits and spend limits (maximum monthly cost) at https://platform.claude.com/spending/spend-limits. If the tax season forecast exceeds them, the team follows the steps for requesting higher limits. The guide at https://platform.claude.com/docs/en/api/rate-limits covers usage tiers and such requests.